# Glossary of terms for Claude's web search tool

**Web search tool.** A stable Claude Platform tool that connects Claude to real-time web content. Developers use it when a question concerns something later than the model's knowledge cutoff. The answer carries citations that point to sources found in the search results.

**Tool version.** The dated value in the tool's `type` field. There are three:

| Version | What it provides |
|---|---|
| `web_search_20250305` | Basic search |
| `web_search_20260209` | Introduces dynamic filtering |
| `web_search_20260318` | Dynamic filtering, plus response inclusion control for agentic workflows |

By default, the two newer versions are not eligible for Legacy ZDR (Zero Data Retention), EFS ZDR or HIPAA readiness.

**Basic search.** The mode in which all results land in Claude's context window, including material that has nothing to do with the request.

**Dynamic filtering.** The mode in which Claude writes and executes code that sifts the results first, so that only relevant content enters the context window. Requests that search heavily consume fewer tokens this way. It requires `web_search_20260209` or newer, together with a Claude 4.6 or later model or Claude Mythos Preview.

**`allowed_callers`.** The tool field that says where a search is called from. From `web_search_20260209` onward its default is `["code_execution_20260120"]`, which places the search inside code execution and lets filtering run. The value `["direct"]` calls web search directly, with no filtering.

**`max_uses`.** The tool parameter that caps how many searches happen in a turn in the Messages API. A system prompt can push Claude toward more searching or toward answering from what it knows, but enforcing a limit takes `max_uses`.